"Set a clear goal for you and for the AI" is lesson 8 of AI Fluency for Scientists (beta) on Claude Academy, and it takes 5 minutes. It teaches that communicating two things clearly, your own goal and your goal for the AI, helps you get the kind of help you are looking for. The reason is that how you frame your goal changes how the AI approaches the problem.